**Q: My plugin sits at `My Tools/Acme-Notes` in the repo, and I typed `my tools/acme-notes` in the Claude plugin directory submission form. Validation won't even run. Why?**

That path breaks two rules. First, each folder on the path to the plugin may use only letters, digits, dots, hyphens, and underscores, so the space in `My Tools` isn't allowed. Rename it to something like `My-Tools`. Second, the plugin path has to be entered with the same capitalization as the repository, so after the rename you would type `My-Tools/Acme-Notes`.

Breaking either rule stops validation in the developer portal, which shows **Couldn’t validate that repository** in place of a report. The error doesn't name its cause, and invalid file names or disallowed `.gitattributes` entries trigger it too.